Writers using a manuscript editor built on Claude Fable 5.1 bring two kinds of text into a chat: their own style guide, and a shared notes file that any collaborator can edit. The developer used to splice both into the system prompt and now needs another place for them.

Claude Fable 5.1 has preserved thinking: the Claude API checks each earlier `thinking` block against the system prompt, tools and messages before it. New content therefore gets appended at the end of the conversation, and the type of message depends on trust.

The style guide is a file the writer expects Claude to follow, so it can go in a user message. The shared notes file is text the writer would not expect Claude to trust, since other people can change it, so it goes only in a `tool_result`. Stored memory also goes only in a `tool_result`.